**Q: Order of operations, please: existing linked workspace, customer-held bucket, EFS currently off.**

First confirm that the workspace isn't on Legacy zero data retention, since Enterprise Frontier Safeguards (EFS) can't be enabled there. A linked workspace is tied to a single customer's user profile, and you turn EFS on in it with the Claude Admin API, using a credential that can attach storage.

1. **Check what changes.** Review what turning on EFS changes. For a workspace with traffic, also review when and where Access Transparency turns on.
2. **Attach the bucket.** The same request turns off Anthropic Human Review.
3. **Attach any key.** It can go in the bucket request or a later one.

When the customer uses a key, hold all requests through the workspace, tests included, until it's attached.